After the head of IT at a university press announced single-conversation chat and file work for everyone, two complaints arrived. One editor saw no change, and a contractor on a custom role had no access.

Chat and Cowork unified, the new unified Claude experience on Enterprise plans, is turned on for the whole organization by an Owner or Primary Owner. Doing so enables it for members with the User, Admin, Owner or Primary Owner role. The editor holds the User role, so she has access and should refresh the Claude app if the new experience doesn't appear right away.

The contractor's case is about permissions. After an admin turns the setting on, members on a custom role get it only if their role also includes Chat and Cowork unified, which is set under "Capabilities" for that role.